SWML call flows and SWAIG functions are two of the subjects that come up when building SignalWire applications, alongside REST APIs, debugging, and two software development kits, the Server SDK and the Browser SDK. One Claude marketplace plugin lists every one of these subjects as part of its coverage. That plugin is named SignalWire, and it is meant for voice, messaging, video, and AI agent applications.